A systems architect sketching a request flow on a slide is tired of hunting for shape buttons. Claude Slides, the presentation template for Claude artifacts available on all plans, has single-letter shortcuts that are identical on Mac and Windows: T adds a text box, R a rectangle, Shift+R a rounded rectangle, O an oval, D a diamond, L a line, and Shift+L a connector.

They work only when he isn't typing and focus isn't on the formatting toolbar or in the properties panel. The new object appears on the slide already selected, and Cmd+Z (Ctrl+Z on Windows) removes it if he pressed the wrong letter. A text box takes one extra step. It opens for typing as soon as it's added, so he presses Escape to finish typing and then undoes it.